**Q: When did Claude Code get plugins, and were they open to everyone at launch?**

Anthropic announced plugin support for Claude Code on October 9, 2025, and plugins launched in public beta for all Claude Code users. The announcement described a plugin as a custom collection of slash commands, agents, MCP servers, and hooks that installs with a single command. Slash commands are shortcuts for frequent operations, MCP servers connect to tools and data sources through the Model Context Protocol, and hooks customize Claude Code's behavior at key points in its workflow.